At a regional nonprofit, one fundraiser gets strong drafts from an AI tool while her colleagues begin from a blank page each time. The executive director asks whether one person's success can spread to everyone else.

The Epilepsy Foundation's Chief Technology and Innovations Officer, David-Alexandre Jost, thinks it can, on one condition. He wrote the Foundation's AWS Imagine grant submission with Claude in a single day, drawing on context Claude already had about his work on Sage, the Foundation's AI epilepsy assistant. In a Q&A with Anthropic, he said the same context that helped him write one grant in a day can help across the organization once people know how to use it.

To meet that condition, Jost said the Foundation was planning to use courses available for nonprofits and teach its core and development teams to build context in Projects and share it.